**What does "Preprocessor directive expected" have to do with calling Claude?**

*New to C#. I ran `dotnet new console`, added the Anthropic package, and pasted a colleague's script over Program.cs. The build stops at the very top of the file, where the lines start with `#`.*

The error comes from the file's header rather than from the Claude API. A `#!/usr/bin/env dotnet` shebang and a `#:package Anthropic@*` directive are syntax for .NET file-based apps. Your `Program.cs` is compiled through the `.csproj` that `dotnet new console` generated, and in that setup either line fails with `CS1024: Preprocessor directive expected`.

Delete both lines. What remains should be a plain body, with `using` statements followed by top-level statements:

```csharp
using System;
using Anthropic;
using Anthropic.Models.Messages;

AnthropicClient client = new();
```